Building "page 1 of many" controls for an agent's search results, Farid resorted to running each search twice, once without limits, just to learn the overall size.

The second run is unnecessary with the TypeScript Agent SDK, because the `Grep` tool's `GrepOutput` can carry the size before pagination. Which field holds it depends on `mode`. In `files_with_matches` mode, which returns a file list, `totalFiles` is the total number of results before pagination and requires Claude Code v2.1.208 or later. In `content` mode, which returns content with matches, `totalLines` is the total number of lines before pagination and requires Claude Code v2.1.210 or later. Both are optional, so Farid handles `undefined`.

```typescript
function totalBeforePaging(output: {
  mode?: "content" | "files_with_matches" | "count";
  totalFiles?: number;
  totalLines?: number;
}) {
  if (output.mode === "files_with_matches") return output.totalFiles;
  if (output.mode === "content") return output.totalLines;
  return undefined;
}
```